**Does moving from Opus to Haiku cost me citations?**

*We run document Q&A on `claude-opus-4-5-20251101` and want to try a Haiku model. I believed citations were limited to the bigger models. True?*

That belief is mistaken. Citations, the Claude API feature that returns the passages supporting each claim, is stable and works with all active Claude models. Both `claude-haiku-5-5` and `claude-haiku-4-5-20251001` support it, as does the `claude-opus-4-5-20251101` model you use today.

Other supported models include `claude-fable-5-2`, `claude-mythos-5-2`, `claude-opus-5-6` and `claude-sonnet-5-6`. Whichever you choose, you turn the feature on the same way, by setting `citations.enabled=true` on each document in the request.